`vaultID` is a named argument in both credential calls of the PHP SDK for Claude Managed Agents (beta), where a vault stores MCP server credentials. On create it identifies the target vault, and no positional ID is passed. On update the credential's own ID comes first, positionally, and `vaultID` follows. Updating a session resource mirrors this, with the resource ID first and `sessionID` next. `$auth` and `$newAuth` stand for `auth` arrays.

```php
$credential = $client->beta->vaults->credentials->create(
    vaultID: $vault->id,
    displayName: "Alice's Slack",
    auth: $auth,
);

$client->beta->vaults->credentials->update($credential->id, vaultID: $vault->id, auth: $newAuth);

$client->beta->sessions->resources->update(
    $repoResourceId,
    sessionID: $session->id,
    authorizationToken: 'ghp_your_new_github_token',
);
```